**`sent_by_user_id` is null on nearly every message I fetch. Broken field?**

It's probably working as designed. In a remote session transcript from the Claude Compliance API, `sent_by_user_id` is filled in for one case: the session is owned by an agent, the message has the `user` role, and a sending user is attributable. The field then records which user sent that particular message.

In every other case it is `null`. That covers all `assistant` messages and any user message on an agent-owned session that can't be attributed to someone. Not every `user` message in a remote transcript comes from a person, so don't expect a sender on each one. The remote session messages endpoint is limited to Claude Enterprise organizations.